An undergraduate preparing for the Putnam faces a claim about every positive integer n and has no idea where to begin. She checks n=2 and n=3, spots a formula and is tempted to trust it.

The solver heuristics in Anthropic's math-olympiad plugin (solver_heuristics.md) cover this under Pólya's "specialize" move: a solver who can't solve the given problem should solve n=3, n=4 and n=5 by hand. The reason given is that "The pattern is often the proof." A warning comes attached. The solver should test past the first nontrivial case, because n≤3 may be degenerate. For the student, that means holding off on the formula and working n=4 and n=5 before building an argument on what the smallest cases seemed to show.